Before a planning meeting, Kwame, a team lead at a translation agency, wants a spreadsheet showing which model each of his company's AI assistants uses and how that model is set up. His overview call gave him a model name for each assistant and nothing more.

On Amazon Bedrock, the beta Claude Managed Agents API keeps the model in a list minimal. Each listed agent's model is a `BetaManagedAgentsBedrockAgentListItemModel`, and that object holds the model's ID only. The list from `GET /anthropic/v1/agents` is therefore enough for Kwame's first column. For the model's other settings, he has to retrieve each agent individually with `GET /anthropic/v1/agents/{agent_id}` and read them from that response.